**I put "never run this deploy script" in my CLAUDE.md, so Claude Code is now locked out of running it, right?**

That line guides Claude, but it does not lock anything. Claude Code treats CLAUDE.md files (instructions you write) and auto memory (notes Claude writes itself) as context. Neither one is enforced configuration, so the decision still rests with Claude. You can improve adherence through wording: the more specific and concise an instruction is, the more consistently Claude follows it. When you need an action blocked regardless of what Claude decides, use a PreToolUse hook instead. For your deploy script, the hook is the mechanism that blocks the action, while the CLAUDE.md entry only tells Claude what you want.